Which reply does a tool call need in Claude Managed Agents (beta)? If a permission policy demands confirmation of an agent, MCP or custom tool call, the approval or denial goes in `user.tool_confirmation`. If the agent called one of your custom tools through `agent.custom_tool_use` and the call is allowed, return the output in `user.custom_tool_result`. If the session has a `self_hosted` environment, and only then, your integration supplies `agent_toolset` results with `user.tool_result`, a job that the SDK helpers and CLI handle for you.